Yalin Gunayer, AI Engineer at the meeting intelligence company tl;dv, called Anthropic "the undisputed winner" for tl;dv in a Claude customer case study. The reason Gunayer gave was that Claude let tl;dv serve its users without any interruptions or delays. Gunayer also listed what the team had observed: consistently fast response times, high uptime, and excellent documentation and SDKs (software development kits).